A freight marketplace runs a Go backend, a PHP admin panel and a handful of Python scripts. Claude produces a weekly lane-pricing spreadsheet by running code in a sandbox, and all three codebases need to pull down the finished file.

Files created by the Claude API's code execution tool are retrieved through the Files API, at the endpoint `GET /v1/files/{file_id}/content`. The name of the download call depends on the SDK language:

| Client | Call |
| --- | --- |
| CLI | `ant files download` |
| Python, TypeScript, Ruby | `client.files.download()` |
| C#, Go | `client.Files.Download()` |
| Java, Rust | `client.files().download()` |
| PHP | `$client->files->download()` |

The Go service therefore calls `client.Files.Download()`, the admin panel calls `$client->files->download()`, and the scripts call `client.files.download()`. These files persist until someone deletes them, while the data in the sandbox container is retained for up to 30 days.